`! ant models list`, typed by the user at the Claude Code prompt, is the way to renew an `ant auth login` sign-in from inside Claude Code. Renewal is needed because the `anthropic` Ruby gem, through at least 2.22.0, returns a 401 after the sign-in's `expires` time. When the Bash sandbox is on, the agent's own run of the command can't save the new token, and the user may then have to sign in again.

```text
! ant models list
```